**If our contract system is hooked up, what happens there after the commercial-legal plugin triages an NDA?**

It depends on the triage result. The nda-review skill in Anthropic's claude-for-legal repository sorts NDAs into GREEN (should need only a signature), YELLOW (needs a lawyer on one or two points) and RED (stop). When a CLM, a contract lifecycle management system, is connected, the skill gives Claude these instructions:

- **GREEN:** offer to create the CLM record in the standard NDA workflow.
- **YELLOW:** offer to create the record with a note attached that lists the flagged items.
- **RED:** do not create a record, because the lawyer decides what happens next.

For GREEN and YELLOW, the instruction is to offer the record.